How can a developer at a hotel group tell whether Anthropic trusts the authority that signed the certificate in front of the room inventory tool? Every call from Claude currently fails at the handshake.

The tool is a Model Context Protocol (MCP) server behind an MCP tunnel in Claude Enterprise, whose proxy repeats `tls handshake failed`. One possible cause is a certificate authority (CA) that isn't active on the tunnel. The developer prints the CA fingerprint and compares it with **Certificates** on the tunnel's page, which an Owner or Primary Owner opens from **Organization settings > Tunnels** in claude.ai.

If the hotel group's own CA was never added, an Owner adds it to the tunnel. If the CA was revoked or has expired, the fix is to replace the tunnel's CA. Research preview tunnels follow these steps only on release 3.0.0 or later.